`invalid_storage_arn` is an HTTP 400 error that occurs on Claude Platform on AWS in connection with External Storage, the Claude API's beta resource for a bucket registered from an organization's own cloud account. Two situations trigger it. In the first, the External Storage ID in the request is neither a bucket ARN nor an `estrg_` ID. In the second, the ID is an `estrg_` ID, but it belongs to AWS storage. `BetaInvalidStorageARNErrorDetails` looks like this:

```json
{"error_code": "invalid_storage_arn"}
```